**Why a reconstructed session shows prompts but no replies**

Someone walking through spans from Claude for Excel, PowerPoint, Word, or Outlook finds each prompt and the recorded tool calls, yet not the words Claude answered with. That gap is expected when the organization uses a standard custom OpenTelemetry collector setup for Claude for M365, as opposed to a collector supplied by an administrator-managed settings document like the Claude for Government one, which follows its own content selection. For the standard setups, the omitted content is the assistant response text.